**What to gather when Okta sign-in to Claude has problems**

An admin who runs into trouble while connecting Okta to Claude for single sign-on (SSO) should collect two things before asking for help. One is a screenshot showing how SAML is configured in the Okta app for Claude. The other is the domain of the organization. With both in hand, an admin of a Team plan, Enterprise plan, or Console organization sends them to the Claude Support team.